Every time Kenji, a Python developer, starts a parallel task, he sets up a fresh copy of his Git repository, finds that his virtual environment is missing from it, and opens another editor window by hand. The setup puts him off running tasks side by side.

Claude Code can do all of it from one prompt. The copy is a Git worktree, a full project copy in a separate directory on its own branch. Kenji writes:

```
Create a git worktree named feature_a in the .trees folder.
Stop if it already exists.
Symlink .venv into the new worktree.
Launch VS Code in that directory with the "code" command.
```

The symlink step covers dependencies that Git doesn't track, such as `.venv`. In the new VS Code window, he runs a separate Claude Code instance on the feature.